Before sharing a Claude Code plugin with other teams, Kwame, a developer advocate, wants it to say who made it, where the code lives and under what terms it's offered.

The manifest `plugin.json` of enterprise-devops shows fields for all of this. That sample plugin comes from the advanced example of the plugin-structure skill, in the plugin-dev plugin of Anthropic's anthropics/claude-plugins-official repository. It uses `name`, `version`, `description`, `author`, `homepage`, `repository`, `license` and `keywords`. Two of these are objects:

```json
"author": {
  "name": "DevOps Platform Team",
  "email": "devops-platform@company.com",
  "url": "https://company.com/teams/devops"
},
"repository": {
  "type": "git",
  "url": "https://github.com/company/devops-plugin.git"
}
```

The sample's `version` is "2.3.1" and its `license` is "Apache-2.0". `keywords` is an array of strings such as "devops", "ci-cd" and "kubernetes". Kwame can keep these shapes and fill in his own values.